**Q: My Claude skill includes an Excel template. How do I upload a binary like that with Terraform, and does the whole thing end up in my state file?**

Use the `source` attribute in a `file` block of the Anthropic Terraform provider's `anthropic_beta_skill` resource. It takes the path of a file on disk and is meant for binary or large files. Terraform state stores only the file's SHA-256, not the file itself.

```terraform
file {
  path   = "my-skill/template.xlsx"
  source = "${path.module}/files/template.xlsx"
}
```

Those hashes are exposed through the read-only `source_sha256` map. It holds the SHA-256 of each file whose content comes from `source`, written as lowercase hex and keyed by the file's `path`. For the block above, the key is `my-skill/template.xlsx`.